The chief technology officer of a publishing company hears that her engineers want AI agents handling pull requests. Her first question is blunt: could code reach the main branch without any human having read it?

With Claude Ship, which Anthropic announced in beta on November 23, 2026, the answer depends on what her organization sets up. The organization's settings and its GitHub branch rules determine what merges. A change can merge without a person's review if the team's approval policy and rules allow it. The approval policy is the file that the team writes in the repository and that the Claude Approvals agent applies. To control the outcome, she has her team read the policy file and the branch rules together and confirm whether they permit a merge with no person reviewing. Observe mode reports what the policy would decide.